Aiko works in support operations and has a Claude Code slash command that fetches information through tools supplied by a separate server. When the answer comes back thin, she can't tell whether the server never started, the calls failed, or the results were dropped.

Those tools are MCP tools, provided by an MCP server. The command-development skill (plugin-dev plugin, anthropics/claude-plugins-official) has a Command + MCP Integration scenario in its testing-strategies reference, aimed at verifying that the server is accessible:

```bash
> /mcp-command
# Verify:
# 1. MCP server starts (if stdio)
# 2. Tool calls succeed
# 3. Results included in output
```

The first check applies when the server is a stdio server. Aiko goes through the three checks in order: server start, successful tool calls, and results appearing in the output.